An economics teacher building a classroom trading simulator wants a model to follow when explaining her quote function to Claude. The `get_stock_price` definition below shows what a good Claude API tool description looks like:

```json
{
  "name": "get_stock_price",
  "description": "Retrieves the current stock price for a given ticker symbol. The ticker symbol must be a valid symbol for a publicly traded company on a major US stock exchange like NYSE or NASDAQ. The tool will return the latest trade price in USD. It should be used when the user asks about the current or most recent price of a specific stock. It will not provide any other information about the stock or company.",
  "input_schema": {
    "type": "object",
    "properties": {
      "ticker": {
        "type": "string",
        "description": "The stock ticker symbol, e.g. AAPL for Apple Inc."
      }
    },
    "required": ["ticker"]
  }
}
```

Each sentence does a job. The opening states the action, and the second restricts valid tickers to public companies on major US exchanges. The third defines the output as the latest trade price in USD. The fourth says when to call it, and the last says that no other stock or company information comes back.